An online bookstore runs its inventory assistant's Claude Enterprise MCP tunnel from Helm in two Kubernetes clusters. The team supplied its own certificate authority (CA) and key, has replaced that CA, and has had the old one revoked. The namespace now holds several Secrets, including a spare from an attempt that failed and was repeated, and a developer wonders which can go.

Clearing these out is the final step of replacing your own CA on Helm, and it's done in each cluster.

Delete:
- the old CA's Secret, whose name was recorded from `certificates.caSecret` before that value changed
- any new Secret that went unused because a step was repeated

Keep:
- the `mcp-tunnel` Secret, which stores the server certificate (`tls.crt`)
- the Secret that `certificates.caSecret` names now, which holds the new CA's `ca.crt` and `ca.key`

Here `mcp-tunnel` is the default install name.